**Q: "Description spectrum" in Claude fluency training: meaning?**

In Anthropic's AI fluency research, the Description spectrum is the range of options you have for shaping what Claude gives you. It is organized by durability, meaning how long a feature affects your interactions with Claude. At the basic end, shaping happens in the moment and affects one response: you iterate, add context or upload a file. At the advanced end, shaping happens in configuration and affects every response that follows, with less effort from you. Setting up a Project, writing a CLAUDE.md and scheduling a workflow are examples. Learners move along this spectrum after picking up their product's signature move, the gateway behavior of iterating in Chat or clarifying the goal in Claude Code and Claude Cowork.